`runner.params.update(...)` edits request parameters in place on the Ruby SDK's tool runner, the beta helper that automates tool calls on the Claude API. It pairs with `next_message`, which steps the runner once and returns only after that turn's assistant message and tool result are in the history. A third method, `feed_messages`, injects follow-up messages between those steps, and used there it does not take over message history. It accepts a splat of messages, not an array.

```ruby
message = runner.next_message
runner.feed_messages({role: "user", content: "Also check Boston."})
runner.params.update(max_tokens: 2048)
runner.run_until_finished
```